**How Claude reads dashboards and alert state from Slack**

Before Claude can report on service dashboards or look into an alert from a Slack channel, it needs a way to read the dashboards and the alert state. In Claude Tag that access comes from the channel's Monitoring connection, with Datadog, Sentry and PagerDuty as examples. The connection is a requirement for monitor and alert watching. Asking `@Claude what can you access from this channel?` shows whether the channel has it.